**Four assumptions that break in multiagent sessions**

Client logic that looks reasonable can misbehave once a Claude Managed Agents session (beta) has subagents. Each subagent runs in its own session thread, and its requests for the client are cross-posted to the primary thread, which is the session-level event stream.

**Assumption 1: the session goes idle when a call needs attention.** The session turns `idle` only when no thread is `running`, so `session.status_idle` may trail a subagent's call by a long time. Act on a call's outcome when the cross-posted `agent.custom_tool_use` event arrives instead of waiting.

**Assumption 2: a call's event always precedes the idle event that lists it.** A subagent's `session.thread_status_idle` can reach the primary stream before the `agent.tool_use`, `agent.mcp_tool_use` or `agent.custom_tool_use` events in its `stop_reason.event_ids`. Sending `user.tool_confirmation` that early can produce a 400 error. Confirm a call when its own event arrives with `evaluated_permission` equal to `ask` (`evaluatedPermission` in Java and PHP, `EvaluatedPermission` in C# and Go).

**Assumption 3: `id` identifies a response everywhere.** One response can show on both the primary thread and the subagent's thread, and the two `id` values can differ. Match on `type` with `tool_use_id` (`toolUseId` in Java, `toolUseID` in PHP, `ToolUseID` in C# and Go), or with `custom_tool_use_id` for a custom tool result.

**Assumption 4: a delegated instruction carries the user's authority.** Under the `auto` permission policy, your `user.message` events can lead the server to allow a call that it would otherwise deny. Messages from the primary thread's agent to a subagent don't count as your intent, and your client posts nothing in that thread, so no content there speaks for you.